**How many identity products the setup needs**

Nadia, a solutions architect, is drawing up a purchase list so that employees can reach the company's AI tool servers with their work accounts. She is unsure which identity products must be on the list and whether two vendors are required.

In the Model Context Protocol (MCP) Enterprise-Managed Authorization extension, two products take part besides the MCP client. The enterprise identity provider (IdP) issues the ID-JAG (Identity Assertion JWT Authorization Grant). The MCP server's authorization server accepts that ID-JAG and returns an access token.

One product can fill both roles, so two vendors are not required. Athenz and Descope, for example, are documented as Available for both issuing and accepting ID-JAGs, while AuthPlane is documented as Available for accepting. MCP's list of such products is not comprehensive, and a missing product or role does not mean it is unsupported.